An online shop tool uses Claude in the background to generate product tags from catalog entries. Merchants see the tags but have no text box and no way to steer the model. The developer is about to write a script that registers every merchant with Anthropic.

He should pause first. The script would create Claude Platform user profiles, which let Anthropic tell one end customer's requests apart from others'. His merchants are end users, meaning people outside his company who use his product or service. When end users cannot direct or prompt the model, the developer should ask the Anthropic account team before creating any user profiles.

The account team is also the contact when Anthropic hasn't said that a platform needs user profiles, or when part of a product is unclear. A developer with no account team asks Anthropic support instead.